An admin who wants lighter or more thorough reviews of GitHub pull requests will find no model picker in the Code Review admin settings, because this Team and Enterprise feature selects the Claude models for its reviews itself. Thoroughness is adjusted through a different setting, one that an Owner or Claude Ship admin chooses: the review level.